**Q: I wrote my own little MCP server that runs on my laptop. My guess is that stdio is the type I want and that secrets go in through env vars. Have I got that right?**

Yes on both counts. In the quick reference of the mcp-integration skill, part of the plugin-dev plugin for Claude Code, the stdio server type has a process as its transport, is best for local tools and custom servers, and uses environment variables for authentication. Claude Code spawns the Model Context Protocol (MCP) server as a child process and communicates with it over stdin and stdout. The skill's example passes values through an `env` block:

```json
{
  "command": "python",
  "args": ["-m", "my_mcp_server"],
  "env": {
    "DATABASE_URL": "${DB_URL}",
    "API_KEY": "${API_KEY}",
    "LOG_LEVEL": "info"
  }
}
```